**`error_subtype` on a managed authorization token exchange**

`error_subtype` refines the failure classification on the `mcp_server_managed_auth_token_exchanged` activity in the Claude Compliance API feed (`GET /v1/compliance/activities`). It is optional and filled when a more specific classification is available for a failed attempt to get an MCP server access token through enterprise managed authorization (auto-connect). What it holds depends on the failure: the OAuth error code returned by the server for authorization-server rejections, the identity provider's own error code for identity-provider rejections, and a reason code for refused identity assertions. Values may be added over time; treat an unrecognized one as a generic failure.

```json
{
  "error_type": "authorization_server_rejected",
  "error_subtype": "invalid_grant"
}
```